The `tool_search_tool_result` format belongs to the Claude API's built-in tool search, where Anthropic uses it internally on the server side. A custom client-side search must not produce it. Such a search always returns a standard `tool_result` with `tool_reference` content blocks, and each referenced tool needs a definition in the top-level `tools` parameter, normally with `defer_loading: true`.

```json
{
  "type": "tool_result",
  "tool_use_id": "toolu_your_tool_id",
  "content": [{ "type": "tool_reference", "tool_name": "discovered_tool_name" }]
}
```